To watch a security scan of a repository as it runs, and then read its results without switching to another screen, a developer can use a single terminal view. Progress takes up the whole window while the scan is going, and the findings become readable there when it is over. The scan itself is performed by the Claude Security plugin for Claude Code. This mode is turned on by passing the `--tui` flag to the `claude-security` command.